Before approving a change, Mei, a security analyst at a shipping company, asks a narrow question: if staff get into a connected app from Claude without seeing its login screen, what is actually being verified?

For Claude's plugin auto-connect, a beta announced on November 3, 2026 for eligible Team and Enterprise plans, the answer has two parts. When Claude connects a member to a plugin, it checks that the person belongs to the organization, and it matches members by email.

Three things go unchecked in that step: SSO (single sign-on), MFA (multi-factor authentication), and the connected app's own sign-in rules. If the app normally asks for a second factor at its sign-in page, Mei should not assume Claude tests for it when it auto-connects someone. Her review should record organization membership and email matching as the basis for the connection.